Before upgrading a lab-notebook assistant, an administrator wants a list of removed sessions whose leftover files might vanish. Upgrading self-hosted Claude Managed Agents from 0.16.0 or earlier on Kubernetes can permanently delete `/workspace` volumes of sessions that were deleted or lost in a restore.

The list comes from the log of the dispatcher, which manages an environment's sandboxes. While the old release is running, run this for each environment, with its namespace in place of `cma`:

```bash
kubectl -n cma logs deployment/cma-dispatcher --since=6m \
  | grep "could not check the claim's session" | grep "403 Forbidden"
```

Every matching line gives a session after `session_id`. The dispatcher writes these lines every 5 minutes, so when an expected session doesn't show up, wait and run the command again. The administrator then copies the needed files from those volumes with their own Kubernetes tools.